**What picks the route to a first EFS profile?**

*No approved profile yet. Console route or create it myself? What decides?*

The deciding factor is whether the Claude Console asked about your end users. It might ask when you create a workspace with Enterprise Frontier Safeguards (EFS) on, or when you turn on EFS for the workspace.

If it asked, answering **No** with EFS selected creates or selects the profile, and you wait for Anthropic's approval. If it didn't ask, or you turned on EFS with the Admin API, create an `application` user profile and request EFS approval for it.

Both routes belong to the whole-application path on Claude Platform, for platforms that hold the key and bucket and answer No about their end users.